**Mantle `403` with no IAM action named**

A `403` from the Mantle endpoint of Amazon Bedrock that names no IAM action has a specific meaning in Claude Code, provided your credentials are valid: your AWS account has not been granted access to the model you requested. To fix it, contact your AWS account team and request access. This case differs from a `403` that names a `bedrock-mantle:` action, which you resolve by granting that action to your IAM identity.